**`claude.yml` in anthropics/claude-code**

`claude.yml` is the GitHub Actions workflow in the anthropics/claude-code repository that answers `@claude` mentions. Two permission mode arguments are involved in those runs. The Claude Code action sets the first one, and the workflow's `claude_args` supplies the second:

```
--permission-mode acceptEdits
--permission-mode auto
```

The repository's `CLAUDE.md` explains that the `auto` argument from `claude_args` comes after the `acceptEdits` argument and replaces it, leaving auto as the permission mode for these runs.